**Controls for a fair effort comparison**

An effort comparison on the Claude API tests several values of `output_config.effort` under three controls. The model is the same for every level. The requests match byte for byte in everything other than that field. Each level also runs in a session of its own, since changing top-level effort in the middle of a session invalidates the prompt cache and distorts the numbers being compared.